**409 error from Claude for Government SCIM**

A 409 error is the refusal that Claude for Government returns when the directory asks, over SCIM, to deactivate, delete, or change the email address of a user whose existing account is active but not yet linked to its directory entry. The directory should resend the request once the account is linked. For someone who has left, the request can be resent after an Owner has deactivated the account.